A thinking `display` setting on the Claude API decides what streams while the model thinks, and it can move two timings in opposite directions. It may put something on screen sooner while making the answer itself arrive later. For that reason a test of the setting records three numbers. The main one is the time until the user first sees anything. Beside it go time to first text and time to finish, which reveal any delay to the answer.